During code review, Ngozi notices that a colleague's Zoom bot logs "joined" as soon as the request to enter the meeting comes back without an error. She asks what the bot should check before it declares success and stops trying.

The join-retry pattern in the Linux transcription bot guide of the Zoom plugin (partner-built/zoom-plugin in anthropics/knowledge-work-plugins) requires two conditions. The call `meeting_service->Join(join_param)` must return `SDKERR_SUCCESS`, the Zoom Meeting SDK's success code, and `waitForJoinCallback()` must also return true. A good return code alone does not count as a successful attempt.

```cpp
SDKError err = meeting_service->Join(join_param);

if (err == SDKERR_SUCCESS && waitForJoinCallback()) {
    std::cout << "[JOIN] Success!" << std::endl;
    return true;
}
```

When either condition fails, the surrounding function, `joinMeetingWithRetry`, treats the attempt as failed and moves on to the next one, if any remain.